# Comparison: a refused repository check and a refused plugin upload

A publishing pipeline on the Plugins API, which is limited to Claude Enterprise organizations, can receive `400` from two different steps. The cause and the repair differ.

## Checking a repository

`validate_repository` reads a public GitHub repository and stores nothing. Its `400` concerns the request itself. The body must be a JSON object with no fields beyond `repository_url` and `ref`. The URL is required, has a maximum of 2,048 characters, carries no credentials, and looks like `https://github.com/{owner}/{repo}`, optionally ending in `.git`. Other hosts, longer paths such as `/tree/main`, and ports besides 443 or 80 are refused. Problems in the marketplace content arrive in the report of a successful request.

## Uploading a plugin or version

Creating a plugin or a version is stricter: content that breaks an upload rule is refused. The usual response is `400` without an `error_code`, nothing is stored, and `message` might name only some of the problems. Check these areas:

- **Form.** Send individual files or one ZIP archive named `*.zip` or `*.plugin`. The archive uses DEFLATE or STORE compression, is unencrypted, has no symbolic links, and may wrap its contents in one top-level folder.
- **Nested packages.** No file inside may end in `.zip`. Packaged MCP servers (`.mcpb`, `.dxt`) are allowed.
- **Volume.** An upload holds up to 5,000 files and 200 MB uncompressed in total.
- **Capacity.** A marketplace holds up to 1,000 plugins, counting ones the API does not list. Anthropic can raise this limit and the file limit.

One limit changes the status: a request body over 200 MB returns `413` with error type `request_too_large`. Additional server checks can also refuse an upload that follows every rule.